**Q: I run a gateway that resells access to the Claude API. Since the developers on it are separate businesses, does Anthropic count their requests as theirs instead of mine?**

No, those requests arrive under your organization. Every call to the Claude API is tied to the organization that makes it, and that includes calls made on behalf of people who use Claude through your product or platform. It makes no difference whether those people ever see the name Claude. Anthropic calls them your end customers. To have each developer's traffic told apart from your own usage and from the other developers' traffic, create a user profile for each one and send that profile's ID on every request you make for them.